**I figured leaving `effort` blank means "use the best setting for the job". My coding agent runs on Claude Opus 4.8. Am I wrong?**

You are. With no value, the Messages API applies the model's default, which is `high` on both Claude Opus 4.8 and Claude Opus 4.7. That is one level under `xhigh`, the recommended start for coding and agentic work on those models.

Effort controls how many tokens Claude spends on a response, and any level other than `high` must be requested explicitly. The value you pass overrides the default. Add this to the request body:

```json
{
  "model": "claude-opus-4-8",
  "output_config": {"effort": "xhigh"}
}
```

The same `output_config` works with `claude-opus-4-7`. Pair `xhigh` with a large `max_tokens`; 64k tokens is a reasonable value to tune from.